# Worked example: choosing a Claude API configuration from a Pareto frontier

A team runs a ticket-triage agent on the Claude API. Its profile shows long loops full of search results, wordy replies, and heavy thinking and tool use. Most tickets are routine, and the eval has headroom.

**Free wins come first.** Old search results are no longer needed, so the team adopts server-side context editing. Compaction was the other server-side choice, and a client-side prune at natural boundaries would need gating on models that run the preserved-thinking check. Short loops, or results still in use, would have ruled all three out. For replies, the prompt shows an example of the desired shape, `max_tokens` acts as a backstop, and a stop-sequence sentinel permits early exits.

**Tradeoffs follow, a notch at a time.** The team lowers `effort`, checks for a newer model in its tier, then drops a tier and re-sweeps effort. Each reduction trades capability directly, so each is tested against the eval. It also tries the advisor tool, which lets a cheaper driver model consult on hard tickets.

The figures below are invented for illustration.

| Configuration | Score | Cost per task |
|---|---|---|
| A: after free wins | 94% | $0.20 |
| B: A with lower `effort` | 93% | $0.14 |
| C: lower tier, effort re-swept | 85% | $0.08 |
| D: cheaper driver with advisor | 88% | $0.15 |

Plotted as score versus cost per task, A, B and C form the Pareto frontier, since no other configuration beats them on both measures. D falls off because B is both better and cheaper. The tickets offered no cheap signal to gate the consult, which left the driver to spot hard cases itself.

The cutover decision reads from the frontier. With a 92% quality bar, the team picks B.